**`updated_at.gte`: computing the next value**

`updated_at.gte` is the lower time bound of an `order_by=updated_at` poll on the Claude Compliance API's remote session list (Claude Enterprise). Derive it from your own log: take the start time of the last completed run and subtract about 2 hours. "Completed" means `next_page` came back `null` and the transcripts were fetched; the initial default-order listing qualifies as a run. Avoid reusing the greatest `updated_at` you received. During a long turn it can lag activity by 1 hour or more, and sessions' times aren't always stored in chronological order.